Designing custom merch, such as team shirts or event hoodies, inside a chat conversation is the job of a plugin on the Claude marketplace. The user and the plugin work on the design together without leaving the chat. That plugin is Merch Maker, which carries the tagline "Turn an idea into merch" and has its marketplace page at claude.com/marketplace/plugins/merch-maker.